A website-monitoring service written in TypeScript needs Claude to visit customers' pages and describe what appears. Its developer wants the browser shut down even when a run throws an error halfway.

The browser toolset in the Anthropic TypeScript SDK (beta) pairs a provider's driver, the object that operates the browser, with the tool runner, which runs the agentic loop. The runner never closes the toolset, so the close call belongs in `finally`. Here `example-browser-provider` and `ExampleBrowser` are placeholders for a real provider's package and class.

```typescript
import Anthropic from "@anthropic-ai/sdk";
import { ExampleBrowser } from "example-browser-provider"; // made-up provider

const client = new Anthropic();
const browser = new ExampleBrowser();
try {
  const runner = client.beta.messages.toolRunner({
    model: "claude-opus-5-6",
    max_tokens: 1024,
    tools: [browser],
    messages: [{ role: "user", content: "Open example.com and tell me its heading." }]
  });
  for await (const message of runner) {
    console.log(message);
  }
} finally {
  await browser.close();
}
```

Messages arrive through `for await`, and the client shown calls the Claude API.